Curious how often Anthropic touches the company's Azure key, the developer of a Claude-based parts-lookup bot for a bicycle repair chain plans to read the vault's logs after launch. The vault is brand new, and nobody has configured any logging on it.

As things stand, there would be nothing to read. With customer-managed encryption keys (CMEK), where Claude Platform or Claude Enterprise uses a key held in the customer's Azure Key Vault, Anthropic's key operations leave an audit trail only when the vault has a diagnostic setting for the `AuditEvent` log category. A vault without that setting keeps no trail of them. The setting is one of the Azure prerequisites, so the developer should add a diagnostic setting covering `AuditEvent` to the vault before creating the key or granting Anthropic access.